**Why only one kind of session looks broken on Windows**

Marek, a data engineer on Windows, notices something odd. The Claude Code sessions he opens through agent view look clean, yet the one he starts himself by typing `claude` leaves remnants of old output on the screen.

The difference is full repaint, in which Claude Code redraws every cell on every frame instead of sending only the changed cells. On Windows, Claude Code already turns it on automatically for background sessions and agent view. An interactive session launched directly in fullscreen rendering (a research preview) is the only case on Windows where the variable `CLAUDE_CODE_ALT_SCREEN_FULL_REPAINT=1` has to be set by hand.

Marek leaves his background sessions alone and launches the interactive one like this in PowerShell:

```powershell
$env:CLAUDE_CODE_ALT_SCREEN_FULL_REPAINT = "1"
claude
```